**How do I turn down someone's request for a higher spend limit through the Claude API?**

Use the Deny Spend Limit Increase Request endpoint, which denies a pending spend limit increase request. Send a POST request to this path:

```
POST /v1/organizations/spend_limit_increase_requests/{spend_limit_increase_request_id}/deny
```

Replace `{spend_limit_increase_request_id}` with the ID of the request you want to reject. It is a string, and it goes in the URL path. The call is meant for requests that are still pending. If the request was already approved, you get HTTP 400 back. Also expect Anthropic to email the person who asked, unless you set the optional boolean `suppress_notification` in the request body.